Someone facing a long document may want to grasp what it says without going through every page. If the document is a PDF, one route is to upload the file and ask Claude for a summary of its content. Uploading PDFs for summarization was the use of Claude described in a reference answer from the evaluation set of the Claude Cookbook's retrieval augmented generation guide, which was published on July 2, 2024.